User profiles fit a support chatbot that an app builds on the Claude API for its users. Each person chatting with the bot is an end customer, that is, a customer using Claude through the app maker's product. Because Anthropic ties requests to the organization making the call, these conversations arrive under the app maker's organization. Creating a user profile for each end customer and sending its ID on that customer's requests lets Anthropic tell one customer's traffic from another's.